**What happens in oncall-kit's weather routine if it can't fetch metrics? I'd worry it reports all clear because it sees no errors.**

The fictional `weather-week.md` example in anthropics/oncall-kit shows exactly this case, and the routine does not report all clear. When the metrics fetch fails, it records the missing source as a data gap, keeps the mood (its health label) at the previous level, and skips posting:

```
Wed 03:20  full cycle · metrics fetch FAILED · data_gaps=["metrics"] ·
           mood held at partly_cloudy (a missing signal is not a green
           signal — rule 18) · skip
```

The behavior follows rule 18, which the log states as "a missing signal is not a green signal". The mood had been `partly_cloudy` since Tuesday afternoon, so it stayed there.